**When compliance posture rests on the provider and the device**

In certain Claude Desktop on 3P (third-party provider mode) deployments, conversation content is sent nowhere but the inference endpoint that the customer configured, and the app keeps it stored on the local device. The provider governs how data is handled at that endpoint, and the provider together with the customer-controlled device environment determines the compliance posture. This description fits deployments on Amazon Bedrock (governed by Amazon Bedrock) and on Google Cloud's Agent Platform (governed by Google Cloud).